Speed of delivery and automatic protection are both claimed for apps once they are deployed on Vercel. According to Vercel's listing on the Claude Marketplace, each deployed app sits milliseconds from the user, and the service credited for that is Vercel CDN (content delivery network). The automatic security comes from a second service, Vercel Firewall.